Rescoring is stable on a sewing-pattern helper, so its developer doubts that rebuilding matters. Claude synthesizes a corpus of technique notes from a prompt, the eval scores answers drawn from those notes, and every edit so far has been compared with one baseline corpus.

One earlier hill-climb (a loop of edits scored against a fixed eval) shows the risk. Rescore noise there was near ±1.4 on the train mean, the average over the cases read while iterating. Three builds of the same prompt spanned ~7 points. Every edit had been compared against a single baseline build, and the loop could not tell any of them from the default.

Those figures describe that climb only. To get his own, the developer follows the `/claude-api hillclimb` pre-check: rebuild the corpus two or three times from the unchanged prompt and score each build alike.